`releaseChannel` was added to Claude Desktop for third-party (3P) deployments in v3.1623.0, released on 2026-10-20. With the value `staggered`, devices update to releases that Anthropic marks after those releases have fully rolled out on `stable`. There are two consequences to plan for: staggered devices skip the releases in between, and fixes reach them later.